Moving a saved login of the Anthropic CLI (`ant`) to another workspace takes more than editing its settings, because tokens issued earlier aren't rebound by a config change. A fresh sign-in under that profile is what produces a Claude API token for the new workspace:

```sh
ant auth login --profile <name>
```

This step follows any use of `ant profile set` that changes the profile's target, for example its `workspace_id` key.